**Check registered URIs before editing a live Claude OAuth app**

A review that limits sign-in to test users is a possible result of one preparation step for connector sign-up with Claude, currently in beta, when the OAuth app is live. So a developer first looks at whether the app already has a registered address pointing to their authorization server. If it has none, they add one on the app's **Settings** tab and click **Save changes**. The item being added, and the possible trigger of that review, is a new redirect URI.